**Does every MCP request over HTTP need a header saying which method it is? The method is already in the JSON body.**

Yes. In the Model Context Protocol (MCP) Streamable HTTP transport, revision 2026-07-28, the `Mcp-Method` header is required on all requests. Its value is copied from the `method` field of the JSON-RPC body, so a tool call carries:

```http
Mcp-Method: tools/call
```

The duplication is deliberate. Streamable HTTP mirrors selected body fields into HTTP headers so that intermediaries such as load balancers, gateways and observability tooling can route and inspect a request without parsing the body. A client that sends the method only in the JSON body is not compliant with this revision.